**Worked example: finding products that spend without converting**

Suppose that an online store advertises on Google, Microsoft and Meta, and its manager uses the Windsor.ai for Shopping Feeds plugin in Claude to review ad spend product by product.

She starts with the overall picture:

```
/product-performance
```

For every product, the report gives spend, clicks, conversion value and ROAS (return on ad spend) over the last 30 days. It spans Google Ads Shopping and Performance Max, Microsoft Ads Shopping and Meta Ads catalog ads, and it includes free listing clicks too.

Next she isolates the products that cost money and bring no conversions:

```
/wasted-product-spend
```

This command looks at Google Ads, Microsoft Ads and Meta Ads catalog ads. Along with the products that spend without converting, it offers fixes. None of those fixes runs until she approves it.

Before approving, she asks follow-up questions that the plugin's ad skills are meant for. A question about cost, impressions and clicks for a Google campaign, ad group or keyword belongs to the google-ads skill. A question about spend on a Microsoft Advertising (Bing Ads) campaign, ad group, keyword or ad belongs to microsoft-ads. For Facebook and Instagram placements, facebook-ads covers Meta Ads metrics at campaign, ad set or ad level. Each of the three skills can manage its platform as well as analyze it.

Once she has checked the figures, she approves the fixes that she wants, and they run.